Who must be served, by what method and by what deadline depends on the court's rules, and individual courts add their own page limits, font requirements and standing orders. A clinic student's first draft has to account for all of these alongside the caption. The approach is to use the rules that were ingested into the clinic's setup and mark the gaps with flags. That work happens in the jurisdiction step of `/legal-clinic:draft`, a skill for law school clinics in Anthropic's claude-for-legal repository.